**Q: I assumed the Claude Compliance API would only tell me that an OAuth app was changed. Can I see what actually changed, with before and after values?**

The activity can include that detail. `platform_oauth_app_updated`, returned by `GET /v1/compliance/activities` when an OAuth app was updated, has an optional `updates` array. Each entry in the array has three fields:

- `type`: the OAuth app field that changed, for example `redirect_uris` or `scopes`
- `previous_value`: a string
- `current_value`: a string

Compare `previous_value` with `current_value` to see the change for that field. Because `updates` is optional, code that reads these activities should handle a record without the array.